Yuki trimmed her organization's list of reachable hosts down to an internal package mirror. Testing on a signed-in Mac, she finds that a sandboxed command in Claude Code still downloads from an old vendor site that she left off the list.

The **Allowed egress hosts** list in the Enterprise Admin Console isn't the only thing that opens hosts. While a developer is signed in, Claude Code's sandboxed commands can also reach the hosts in the computer's `sandbox.network.allowedDomains` and in its `WebFetch(domain:…)` allow rules. If either place in the computer's managed settings names the vendor site, the command gets through.

Leaving a host off the console list therefore doesn't block it. Yuki blocks it by adding the vendor's host to `sandbox.network.deniedDomains` in the console's JSON.